**Q: Shell commands under Claude Code's privacy mod: what gets checked?**

For Bash, PowerShell and Monitor, the mod reads the whole input plus the text of each script that `command` names outside a git or gh command. The call is refused if these hold the account's email address and a word that declares who is calling, such as `User-Agent` or `curl -A`. A line that only touches files, with commands like `cat` or `mv`, has no scripts read.

Other shell-like tools can be covered through the `shellTools` option, which takes up to `MOST_NAMED_TOOLS` names. For a tool named there, the same test applies to the whole input and to the text of each script named anywhere in it.